**Diagnosing a failed download by what storage saw**

Whether your storage saw a request decides where to look when Claude can't get a file from your connector's tool. A `GET` that arrived shifts attention to the reply: its status (anything other than `200` or `206`, redirects included, fails), size, digest, and `ETag`. With no `GET` at all, rule out plan mode in Claude Code, verify the URL's host against the requirements, and review the rules for targets, plus the separate rules for `include`. In that case the item under review is the download target your MCP server returned in this experimental feature.